**Leftover key from a usage-reporting job**

*Asked:* I'm fairly new here. A colleague gave our cost-reporting job a new organization-level key last week, it's running fine, and she asked me to remove the one it used before. We manage everything at platform.claude.com. Do I need to log in to claude.ai for that?

*Answered:* No, stay in the Claude Console. An organization managed at `platform.claude.com` uses a Console Admin API key, a stored secret that belongs to the organization and manages it rather than calling Claude. Delete the old one on the Admin keys page, https://platform.claude.com/keys/admin-keys. Because the replacement is already in use and its calls succeed, you're at the right point to do it. The API settings page in claude.ai is where Enterprise Admin API keys are deleted, for Claude Enterprise organizations.